An accounting-practice app starts a separate agent run for every client's spreadsheet cleanup. The developer has been adding random prefixes to temporary filenames so that parallel runs won't overwrite one another.

With Claude Managed Agents (beta) in a cloud environment, that workaround isn't needed for sandbox files. Every session gets an isolated Linux container of its own, and sessions do not share filesystem state. `bash` and the file tools run in that sandbox, limited by environment networking, the tool set, and permission policies.

One exception matters: sessions that attach the same memory store do share that store. If two client runs attach one store, both use the same contents, so the developer should attach a common store only where sharing is intended.